Before an agent starts tidying product data for a tile wholesaler, its developer has to choose how tool calls get approved, and cannot work out where in the PHP definition that setting is nested.

Claude Managed Agents expresses it as a permission policy on the agent toolset's default configuration. For the `auto` policy, the Claude PHP SDK (1.0.0+) nests three `::with()` calls, all on classes from `Anthropic\Beta\Agents`:

```php
BetaManagedAgentsAgentToolset20260401Params::with(
    defaultConfig: BetaManagedAgentsAgentToolsetDefaultConfigParams::with(
        permissionPolicy: BetaManagedAgentsAutoPolicy::with(),
    ),
)
```

The innermost call, `BetaManagedAgentsAutoPolicy::with()`, is written with no arguments at all; SDK versions before 1.0.0 require a `type:` argument on most `::with()` calls. The whole expression is an entry in the `tools:` array of `$client->beta->agents->create()`. Under `auto`, a tool call can pause for approval, so the wholesaler's event loop must be ready to answer it.